# Following one Claude API request from client code to the server

A call to the Claude API can stop at three places on its way: in the SDK, at a company gateway if there is one, and at the API's own checks. Knowing the order makes a failure easier to place.

**Inside the SDK.** The Python and TypeScript SDKs will not send a request without a credential. They fail locally, which means no 401 response exists in that case.

**At a proxy or gateway.** The header that carries the key depends on the client release. SDK and `ant` releases that send API version `2026-10-21` by default place the API key in `Authorization: Bearer`; Microsoft Foundry clients do not. A gateway that reads only `X-Api-Key` finds nothing from such a release, and the outcome is a 401. The fix is to make the gateway read `Authorization`.

**At the API: the credential.** The API takes a credential in `x-api-key` or `Authorization`. It answers 401 `authentication_error` if the credential is absent, if the API key has an invalid format, or if the key was revoked or deleted.

**At the API: the body.** A 400 `invalid_request_error` covers problems with the request's format and parameters:

- the body is malformed JSON;
- `model`, `max_tokens` or `messages` is missing, all three being required;
- a parameter has the wrong type, such as a string in place of an integer;
- `messages` is an empty array.

Resending the same body does not help, because a 400 is not retryable. A client-side check can catch most of these earlier by confirming a valid model ID in `model`, a positive integer in `max_tokens` and at least one item in `messages`.